**I interrupted the agent first, yet `sessions.update()` on the session's `agent` still gives me a 400 with `workflow_run_open`. What am I missing?**

An interrupt ends no run. In Claude Managed Agents (beta), updating a session's `agent` through `sessions.update()` returns 400 with `workflow_run_open` while any dynamic workflow run is open, and a paused run counts as open. A `user.interrupt` on the primary thread stops the agent's turn and leaves the runs open, so the error stays.

There are two ways to clear it. Send a `user.message` asking the agent to stop its runs, or wait until every run has sent `workflow_run.status_ended`. Waiting has a catch: a paused run might not end by itself. Retry the update once no run is open.